**Decision Guide: Which Part of the Dragonboat Plugin Fits the Job?**

The Dragonboat plugin for Claude gives product, engineering and go-to-market teams access to live data and insight held in Dragonboat or synced into it from other tools. Its marketplace listing sorts what it offers into areas, and matching a need to an area shows where to begin.

**If the need is setting direction,** look to strategy and steering. The listing says teams can create goals and OKRs (objectives and key results) there, ask for progress updates, and both analyze investments and adjust them.

**If the need is making sense of raw feedback,** look to insights and feedback. Per the listing, calls, meeting notes and similar insights become intake that has semantic and ontology meaning. Teams can then analyze that intake, rank it by priority and link it to items in the portfolio.

**If the need is choosing between plans,** look to products and roadmaps. The listing describes planning roadmaps with scenarios and their ripple effects displayed ahead of any commitment.

**If the need is knowing whether the work paid off,** look to outcomes. The listing's claim here is automated outcome tracking, plus help spotting opportunities and risks of a strategic or investment nature.

Investments show up in two of these areas: strategy and steering is where they are analyzed and adjusted, and outcomes is where risks to them are spotted.